The continuation request of a mixed server and client tool turn is a second `client.messages.create` call in the Anthropic Python SDK. It reuses the original `tools`, replays the first `response` as an assistant message, and appends `tool_results`, the list of client `tool_result` blocks, as a user message:

```python
if response.stop_reason == "tool_use" and tool_results:
    continuation = client.messages.create(
        model="claude-opus-5-6",
        max_tokens=4096,
        tools=tools,
        messages=[
            *messages,
            {"role": "assistant", "content": response.content},
            {"role": "user", "content": tool_results},
        ],
    )
```

The Claude API returns a 400 if `tools` no longer defines the waiting server tool.